**MCP resource-not-found error code**

The resource-not-found error of the Model Context Protocol (MCP) received a different code in the 2026-07-28 revision of the specification. It had been `-32002`, and the revision changed it to `-32602`, the Invalid Params code. The stated reason was alignment with the JSON-RPC specification, and the change was tracked as SEP-2164.